`ZoomVideoSdkProvider` is the component that bootstraps the SDK lifecycle in the Zoom Video SDK React Native wrapper. That description comes from the Zoom plugin, a partner-built Claude plugin for planning, building and debugging Zoom integrations, kept in Anthropic's knowledge-work-plugins GitHub repository. The plugin characterizes the wrapper as a provider/context design combined with helper objects. Under that design the provider gets the SDK going, while `useZoom()`, or the handler, exposes the helper modules that an app calls.